**Q: All I want is for people to mention @claude in our issues and pull requests and get a response. I assume the Claude Code Base Action is what I install for that?**

No, that is the job of a different action. For simply tagging @claude in issues and pull requests out of the box, the Claude Code Base Action's README sends you to the Claude Code action and GitHub app, `anthropics/claude-code-action`. The base action, `anthropics/claude-code-base-action`, runs Claude Code as a step in a GitHub Actions workflow with the inputs you provide, and it is meant for building a custom workflow on top of Claude Code. Choose `anthropics/claude-code-action` for ready-made @claude tagging.